An unfiltered `GET /v1/compliance/activities` request to the Compliance API returns Security posture activities together with the rest of the Activity Feed, for organizations that have these activities. Their `type` is `org_security_control_attestation_updated`, and each one records what happened to an attestation, a person's recorded statement about a security control. An integration that reads the whole feed therefore receives them already. The exception is an integration whose requests carry an `activity_types[]` filter that leaves this type out.